`DOC_TEST_MODE` is an environment variable read by Anthropic's Python example of an orchestration mode, a Claude API session switch for fan-out to parallel subagents. When set, it caps the main and subagent loops at one turn and total subtasks at 2, so an automated docs harness can validate the file quickly. Leave it unset for the full orchestration.

```python
DOC_TEST_MODE = bool(os.environ.get("DOC_TEST_MODE"))
MAX_TOTAL_SUBTASKS = 2 if DOC_TEST_MODE else 200
MAX_SUBAGENT_TURNS = 1 if DOC_TEST_MODE else 15
MAX_MAIN_TURNS = 1 if DOC_TEST_MODE else 30
```